**Q: My understanding is that a Windows app using the Zoom Video SDK should wait for a callback before subscribing to someone's video. Is that right, and can I trust the samples on it?**

Right on both counts, going by the Zoom plugin's UI Integration Guide for the Zoom Video SDK on Windows. Its production checklist says to subscribe to video only after one of two callbacks has fired: `onUserJoin` or `onUserVideoStatusChanged`. The guide's production quality review checked video subscription timing across the Windows samples and marked it as a pattern followed correctly, since all of them waited for one of those callbacks before subscribing. Audio timing was different: the review flagged it as a problem in the Win32 sample and the C++/CLI Wrapper.